A business journalist is fact-checking a paragraph about a razor subscription brand and its use of AI in customer service. Her draft says three quarters of its tickets are automated, but a colleague's notes say about two thirds. She needs to know who is right.

Both numbers appear in Anthropic's case study on Kodif, the customer support automation platform that uses Claude in Amazon Bedrock. The summary list near the top says that Kodif automates 65% of Dollar Shave Club's support tickets. The results section further down says that Dollar Shave Club achieved 75% automation. The case study does not explain the difference.

The accurate way to report it is to give both figures and say where each one appears: 65% in the summary list and 75% in the results section. Citing only one would hide that the Kodif case study states two.